Lena coordinates volunteers for a food bank. Some days she rearranges her list visually, and on other days changes get made from a terminal. She worries about ending up with two lists that disagree.

The task board in the visual dashboard of Anthropic's productivity plugin (anthropics/knowledge-work-plugins) avoids this by keeping no separate list: it reads and writes the same `TASKS.md` file that Claude and the user edit. According to the plugin's task-management skill, the board auto-saves changes, so Lena has no save step to remember. It also watches for external changes and syncs when the file is edited via the CLI (command-line interface). Drag-and-drop reordering works for individual tasks and for whole sections.

Lena can drag a pickup task to the top of the board and still see an edit made from the command line show up there.